A finance controller sees the AI line in the budget growing. The engineering team insists on running the model at its more thorough settings, and she asks whether a newer model might need less.

Three companies found exactly that, according to Anthropic's article "How to evaluate new models." Optiver, Deloitte, and Factory each found that a new model at a lower effort setting matched or beat an earlier model at a higher effort. An effort setting determines how much a model reasons, checks, and explores before answering, and more effort often equals more tokens. Optiver's case shows the pattern: on its trading intern exam, Claude Opus 5.5 at medium effort scored 75.7%, against 75.0% for Claude Opus 5 at extra-high. These are results on those firms' own tests, so she can ask engineering to re-test every effort level on their own work.